An organization on a self-serve Claude Enterprise plan that started paying by card and now prefers ACH bank transfer can change over whenever it likes, and the same holds for moving among ACH, debit card and credit card in any direction. A Primary Owner, an Owner, or a custom role whose Billing permission is "Can manage" does it in Organization settings > Billing.